**Troubleshooting the Claude Cookbook Slack bot for Claude Managed Agents**

These checks apply to the Python data analyst bot built with Bolt for Python and the Anthropic Python SDK.

*Setup fails with a `RuntimeError` naming an `ANALYST_` variable.* The bot needs `ANALYST_ENV_ID`, `ANALYST_AGENT_ID` and `ANALYST_AGENT_VERSION`. Run the `data_analyst_agent.ipynb` notebook first, since it saves all three to `.env`.

*Setup prompts for a token.* It looks for `SLACK_BOT_TOKEN` and `SLACK_APP_TOKEN`, asks for whichever is absent and stores the answer in `.env`. The bot token is the Bot User OAuth Token (`xoxb-...`) on the OAuth & Permissions page. The app token (`xapp-...`) is generated under Basic Information → App-Level Tokens with the `connections:write` scope. Keep `.env` out of version control.

*The bot is silent in a channel.* Confirm that the Slack app was made through Create New App → From a manifest with `slack_app_manifest.yaml`, that it was installed to the workspace, and that `/invite @databot` was run in that channel. A missing public URL is not the cause: the manifest enables Socket Mode, which delivers events over a WebSocket, along with the required scopes.

*Slack sends the same event again.* Slack retries any event that is not acknowledged within three seconds. The `@app.event("app_mention")` handler should call Bolt's `ack()` callback immediately and leave file upload, session creation and streaming to a background `threading.Thread`.

*The agent does not find the CSV.* Two things must agree. The session's resources need an entry for the file uploaded to the Anthropic Files API, and the question needs the path:

```python
mount = "/mnt/session/uploads/data.csv"
resources.append({"type": "file", "file_id": uploaded.id, "mount_path": mount})
question += f"\n\nThe data is mounted at {mount}."
```